Aisha wrote a cleanup script that detaches closed teams' workspaces from her university lab's tracing backend. The first run succeeded. When a scheduler ran it again over the same workspaces, it crashed with "not found" errors, and she suspected a broken URL.

The script calls the Claude API's beta Remove a Telemetry Destination Workspace endpoint, `DELETE /v1/organizations/telemetry_destinations/{destination_id}/workspaces/{workspace_id}`, which removes one workspace from the list kept by a telemetry destination, the receiver of workspace spans. This endpoint returns 404 when the workspace isn't on that destination's list. The first run had already removed those workspaces, so the second found nothing to remove.

Aisha changes her script to log a 404 and continue with the next workspace. She keeps separate handling for 400, which the API returns for a destination whose `workspaces.type` is `all`.